**Annotated trace: why a webhook handler asked for the wrong resource (Claude Managed Agents, beta)**

A service listens for `deployment_run.*` webhook events from scheduled deployments, which run an agent on a cron schedule. Its job is to report whether each trigger attempt produced a session. The first version logged this request, with IDs shortened:

```
POST /v1/deployments/drun_...
```

The line has three faults.

1. **The ID belongs to another resource.** The prefix `drun_` marks a deployment run record, of which there is one per trigger attempt. Paths under `/v1/deployments/` expect a `depl_` ID, which identifies the scheduled deployment itself.
2. **The method is wrong for a read.** `POST` is the method of the deployment operations CreateDeployment, UpdateDeployment, PauseDeployment, UnpauseDeployment, ArchiveDeployment and RunDeployment. The run operations, ListDeploymentRuns and GetDeploymentRun, use `GET`.
3. **The path names an update.** `POST /v1/deployments/{deployment_id}` is UpdateDeployment, which changes configuration.

The handler did pick the right field from the event. `data.deployment_run_id` holds the run ID, and that value is what GetDeploymentRun needs:

```
GET /v1/deployment_runs/{deployment_run_id}
anthropic-version: 2026-10-21
anthropic-beta: managed-agents-2026-04-01
x-api-key: <key>
```

With the record in hand, the handler branches on the outcome. A `session_id` means that the attempt created that session. An `error.type` gives the reason for a failure, for example `vault_not_found_error` or `session_rate_limited_error`. In the Python SDK the same lookup is `client.beta.deployment_runs.retrieve`, TypeScript names the resource `deploymentRuns`, and the SDK adds the beta header automatically.